Two administrative tasks on the Claude Platform became scriptable on August 18, 2025. Retrieving organization information was handled by an endpoint newly added to the Admin API. Monitoring how much an organization used and what that usage cost was handled by a separate release from Anthropic that day, the Usage and Cost API, aimed at administrators.